One named culprit looked like a short afternoon to the maker of a chess-coaching app on Claude Haiku 5.5. The Claude API response pointed at a single change to earlier content, yet his code also strips a per-turn reminder and drops old board screenshots in that same request.

This is how preserved thinking reports. When several prefix edits (changes to `system`, `tools` or messages already sent) invalidate `thinking` blocks on one request, the API reports only the earliest edit. The diagnosis header names the cause for the first failing block, and the kind says `multiple`. That value tells him more edits exist without listing them. For the complete set he runs `prefix_diff.py` on the pair of requests where the conversation first broke.

The Message Batches API sends no diagnosis header while the enforcement field is unset, and each cloud platform decides whether to forward the header on a 200.